# Worked example: reading one grouped bucket of Claude Enterprise usage

An analyst at an organization on a Claude Enterprise plan queries the Claude API's legacy report, `GET /v1/organizations/analytics/usage_report`, with a `read:analytics` key. (A new integration would use `GET /v1/organizations/analytics/usage`.) The request sets `group_by[]=product` and `group_by[]=speed`. One bucket from the `data` array follows, shortened and with illustrative numbers.

```json
{
  "starting_at": "2026-09-01T00:00:00Z",
  "ending_at": "2026-09-02T00:00:00Z",
  "results": [
    {
      "product": "chat",
      "speed": "fast",
      "model": null,
      "uncached_input_tokens": 4000,
      "cache_read_input_tokens": 9000,
      "cache_creation": {
        "ephemeral_1h_input_tokens": 300,
        "ephemeral_5m_input_tokens": 700
      },
      "output_tokens": 1500,
      "requests": 12,
      "server_tool_use": {"web_search_requests": 10}
    }
  ]
}
```

**Which period is covered?** The bucket's `starting_at` (inclusive) and `ending_at` (exclusive) span September 1, and `results` holds its usage rows.

**What does the row describe?** It covers `chat` usage at `fast` speed. `model` is null because it wasn't in `group_by[]`. The same rule leaves `claude_tag_category`, `claude_tag_user_id`, `context_window`, `inference_geo`, `rbac_group_id` and `slack_channel_id` unpopulated. Grouped, some of these would show values such as `dm`, `0-200k` or `global`.

**How many tokens were used?** The row reports 4,000 uncached input tokens, 9,000 read from the cache and 1,500 generated, across 12 `requests`. Cache creation arrives in two parts, 300 in `ephemeral_1h_input_tokens` and 700 in `ephemeral_5m_input_tokens`.

**Did anyone search the web?** The path `server_tool_use.web_search_requests` shows 10 searches.

A bucket reports at most its top 100 groups, with no remainder row for the rest.